**The Claude button's `<a>` element carries its own logo**

The `<a>` element of a Claude button (Claude Platform OAuth, beta) is placed at the spot in the page where the button should appear. The logo is an `<svg>` written inside that element:

```html
<a class="claude-button" href="/auth/claude">
  <svg xmlns="http://www.w3.org/2000/svg" viewBox="0 0 24 24" width="20" height="20" aria-hidden="true">
    <!-- logo path -->
  </svg>
  Sign in with Claude
</a>
```

Since the element holds the logo, the button needs no Anthropic host in the page's Content Security Policy. Linked billing buttons are built the same way.